**Q: I'd like the shortest possible config, just `{"type": "computer_toolset_20260801"}`. Does that behave like my old `computer_20251124` setup?**

Only if your old setup had zoom turned on. On the earlier computer use tool, `enable_zoom` defaults to `false`. On `computer_toolset_20260801` the default is reversed: `zoom`, the action that lets Claude inspect a screen region at full resolution, is enabled unless you say otherwise. A bare entry with no `configs` therefore lets Claude zoom.

That leaves two valid options. Implement `zoom` in the environment that runs Claude's actions, or switch it off and keep your previous behavior:

```json
{
  "type": "computer_toolset_20260801",
  "configs": {
    "zoom": { "enabled": false }
  }
}
```

Don't carry `enable_zoom` over to express the choice, because the toolset rejects that field.